`$client->beta->sessions->resources->list($session->id)`, in the beta namespace of the Claude PHP SDK, returns the resources attached to a Managed Agents session. The entries are found in the result's `data` property, and each one carries a `type`. One type needs care: an entry whose `type` is `memory_store` has no `id`. A loop that reads `$entry->id` should therefore skip those entries first.

```php
$listed = $client->beta->sessions->resources->list($session->id);
foreach ($listed->data as $entry) {
    if ($entry->type === 'memory_store') continue; // has no id
    echo "{$entry->id} {$entry->type}\n";
}
```